After Leila pointed her worktree-based agents at the main checkout for their configuration, a formatting hook started behaving oddly. It uses relative paths, and those paths now land in the main checkout instead of the worktree where the agent is working.

This follows from the `projectConfigRoot` option in the TypeScript Agent SDK, which requires Claude Code v2.1.275 or later. The option holds the absolute path of the trusted checkout that `cwd` is a worktree of. When it is set, hooks, helper scripts such as `apiKeyHelper`, and stdio MCP servers start with that directory as their working directory.

```typescript
const options = {
  cwd: "/work/feature-login",
  projectConfigRoot: "/work/main",
};
```

With this object passed to `query()`, her hook starts in `/work/main`, not `/work/feature-login`. `CLAUDE_PROJECT_DIR` also points to `/work/main`. Leila should review each hook, helper script, and stdio server that assumed it would start in the worktree.